The USAFacts Government Data Connector, which links Claude to government data, is beginning with one area and expanding. In its Claude marketplace listing, USAFacts writes: "We're starting with economic data and adding more government datasets over time." The listing directs readers to https://usafacts.org/claude-connector/ to learn more about the connector and to see which data is currently available.